**I'm in-house at a small company and we just got served. If I run the subpoena-triage skill from claude-for-legal, I can skip hiring outside counsel, right?**

Not for anything beyond the routine. The memo template in Anthropic's subpoena-triage skill opens with a notice headed "NOT A SUBSTITUTE FOR OUTSIDE COUNSEL." It describes the memo as a structured classification and scoping read, meant to support fast decisions on deadlines, holds and engagement. According to the notice, every rule reference is a starting-point heuristic. Jurisdiction-specific analysis, finalizing objections, motions practice and merit calls on privilege all require licensed counsel familiar with the forum. The notice also says to engage outside counsel for any subpoena above routine third-party document scope.